Every `yarn` command can stop on a Linux or WSL2 computer when `~/.yarnrc.yml` doesn't exist yet is listed as a write-denied path. The cause is the unreadable placeholder that Claude Code's sandbox puts in place of a missing listed path. Creating each path ahead of deployment avoids this, though a login can break if `~/.bash_profile` or `~/.xinitrc` is empty, so shell files should get real content. The warning comes from `README-hipaa.md` in anthropics/claude-code and concerns paths added to `sandbox.filesystem.denyWrite`.